**Implementing `computer_toolset_20260801`: the four steps**

`computer_toolset_20260801` is Claude Platform's computer use toolset, a client toolset whose calls run in your application. Handling those calls yourself involves four steps:

1. Set up a computing environment, meaning a virtual or existing display for Claude to interact with.
2. Implement action handlers, which are functions for each action type Claude might request.
3. Process Claude's tool calls by extracting them from the response and running them.
4. Implement the agent loop, which sends results back and repeats until Claude returns no member tool calls.

The Python and TypeScript SDKs also offer a computer toolset class, in beta.